Not every company has to connect a bucket and create an EFS-enabled workspace while preparing to offer Enterprise Frontier Safeguards (EFS) on Claude Platform. Those tasks, numbered 3 and 4 in the setup, are skipped on one condition: every single customer holds its own key and its own bucket. In other arrangements the way they are carried out turns on who holds each of the two. That decision is called the path, and it's chosen before setup begins.